The engineer behind a freight-quote tool prints one line when a Claude request leaves and another when the response returns, and he also measures how long the request takes. He wants the elapsed time to appear between the two log lines and needs to know which function to list first.

In the Anthropic Python SDK, both jobs are middleware: functions that run code before and after forwarding a request with `call_next`. Registering logging first and timing second makes logging wrap timing. The sequence is logging "before", timing "before", timing "after", and finally logging "after".

```python
import time
from anthropic import Anthropic

def logging_middleware(request, call_next):
    print(f"-> {request.method} {request.url}")       # 1
    response = call_next(request)
    print(f"<- {response.status_code}")               # 4
    return response

def timing_middleware(request, call_next):
    start = time.monotonic()                          # 2
    response = call_next(request)
    print(f"{time.monotonic() - start:.2f}s")         # 3
    return response

client = Anthropic(middleware=[logging_middleware, timing_middleware])
```